**Gateway policy or machine settings for cumulative metrics**

Not every session behind the Claude apps gateway reads its metrics format from the same place. A gateway policy's `env` block serves terminal sessions (under the `cli` or `code` key) and Code tab sessions under a `code` policy, provided the conditions for `code` settings hold. Cowork sessions on the user's machine and Code tab sessions under a `cli` policy instead read `env` from client-side managed settings where the session runs, which means the remote host over SSH; add `parentSettingsBehavior: "merge"` to that machine's highest-priority source too. In each place the variable is `OTEL_EXPORTER_OTLP_METRICS_TEMPORALITY_PREFERENCE`, with `cumulative` as the value.